**Removal sessions are reserved for listed ARNs**

The transcripts role and the review role for an Enterprise Frontier Safeguards (EFS) bucket on Amazon S3 each have a removal identity and a list of removal callers. Assuming either role with `sts:SourceIdentity` equal to that identity is possible only for a caller on the list. Everyone else meets a Deny on `sts:AssumeRole` written for `Principal = { AWS = "*" }`, triggered when `ArnNotEquals` finds `aws:PrincipalArn` outside the list. The Terraform file, published for review, labels this trust statement `OnlyNamedRolesMayRemove`.